Hana has just started a home-cleaning business and is still trying out her sales software without having picked a subscription. She wants to test it with an AI assistant and to know she can cut the link later. The software is Supersei, a sales CRM for tracking prospective customers, and the link is the Supersei CRM connector in the Claude marketplace, which lets Claude read and run her Supersei workspace on her behalf. The connector works with any Supersei plan, including trials, so her trial is enough. She adds it with "Add to Claude" on its marketplace page. To end the connection, she can disconnect at any time in either of two places: from Claude, or from Settings > API keys.